Tomás, a freelance web developer, has little patience for conference talks that leave him inspired but unsure what to type next. Before spending time on a recording about getting Claude Code to work without constant supervision, he wanted to know how close it would bring him to having something of his own running.

The Code w/ Claude 2026 session "Stop babysitting your agents" answered this in its description: attendees would leave "one /schedule command away" from their first routine. Routines, in the description's words, make Claude Code "a proactive teammate" that reads a repository and opens a pull request before its developer has opened a laptop. The session was billed as building one end to end and covering trigger, context and steering decisions, so the step remaining for Tomás afterward would be this command:

```
/schedule
```